**Before I write my schema class for Claude structured outputs in Java: any rule on where the class may be declared?**

There is one. A class that you hand to `outputConfig()` in the Claude Java SDK, which derives the response's JSON schema from it, should be either a top-level class or a `static` nested class. If it lives inside another class, include the `static` modifier.

```java
public class TriageJob {
    static class Ticket {      // static nested class
        public String category;
        public boolean urgent;
    }
}
```

Moving `Ticket` out to be a top-level class satisfies the rule too. Either way, you reference it on `MessageCreateParams.builder()` with a call such as `.outputConfig(Ticket.class)`.